`Answer directly without deliberating.` at the end of a user message reduces adaptive thinking, Claude's self-determined reasoning on Claude Platform, for that one turn. The system prompt version covers every turn:

```text
Thinking adds latency and should only be used when it will meaningfully improve answer quality, typically for problems that require multistep reasoning. When in doubt, respond directly.
```

Claude Sonnet 5.6 is an exception. Requesting a direct answer can cause mistakes in its multistep calculations, so begin the conversation with the system prompt text from that model's prompting guide.